Having finished a practice run on a public sample protein, a discovery scientist wants to try his team's own receptor. The guide to Binder Gauntlet, the binder-design skill in anthropics/life-sciences, says to use the same design brief with his own construct, structures, reference panel and constraints.

It also sets an order: controls first. The controls are known binders and non-binders of the target, put through the same screen as the designs. If the screen cannot separate the target's known partner from a shuffled sequence, it will say little about designs. One warning applies if his known binders are antibodies: he should expect the screen to miss some. In the guide's PD-L1 back-test, a three-program screen missed the binding domains of three of the four marketed anti-PD-L1 antibodies tested, and `backtests.md` §1 has the details.